**Worked example: forecasting a monthly tagging job on Claude Opus 5.5**

An online bookshop tags its catalogue descriptions with Claude Opus 5.5 (`claude-opus-5-5`) through the Claude API. Each month the job sends 10 million input tokens and receives 2 million output tokens. The shop's finance lead wants the monthly cost and the period for which the forecast can assume this model.

*Cost at base rates.* Input is $4 per million tokens and output is $20 per million tokens.

- Input: 10 × $4 = $40
- Output: 2 × $20 = $40
- Total: $80

*Cost through the Batch API.* Claude Opus 5.5 requests get a 50% discount on both input and output there, so the same volume comes to $40.

*Where to confirm the rates.* The engineer cites the Claude Platform Pricing page, https://platform.claude.com/docs/en/about-claude/pricing. Its full price list contains the batch discounts, and it also has the prompt caching rates that the team would need if it added caching. A cache read on Claude Opus 5.5 is $0.20 per million tokens, which is 5% of its base input price. That percentage differs by model and cannot be carried over to another one without checking.

*How long the model assumption holds.* Support and retirement are checked on the Model deprecations page, https://platform.claude.com/docs/en/about-claude/model-deprecations. Claude Opus 5.5 has the status Active (legacy), with retirement not sooner than September 22, 2027.

The shop also runs a smaller job on Claude Haiku 5.5. No second lookup location is needed for it, since the deprecations page gives lifecycle status and retirement commitments for every Claude model.